While testing several AWS keys against Amazon Bedrock, Dmitri keeps swapping the key in his credentials file. He restarts Claude Code after each swap, since it keeps the credentials it has already resolved in memory.

An environment variable turns that caching off:

```bash
export CLAUDE_CODE_SKIP_AWS_CRED_CACHE=1
```

By default, Claude Code resolves the AWS default credential provider chain once and reuses the result until five minutes before expiry, or for an hour when there is no expiration. With `CLAUDE_CODE_SKIP_AWS_CRED_CACHE=1`, the chain is resolved on every API request.

The setting has a second effect that Dmitri should know about. The 60-second timeout belongs to the resolve that fills the cache, so with the variable set, each request resolves the chain without that limit.